Bedrock, Vertex and Foundry are short for Amazon Bedrock, Google Cloud Vertex AI and Microsoft Foundry, the three third-party platforms that serve Claude models. Claude Platform on AWS has AWS in its name but does not belong to that group. Anthropic operates it, and it is described as having same-day parity. Code for any of the four still calls for a check of feature availability before it is written.